# How to make a custom Skill self-contained before uploading it

On the Claude API, an Agent Skill (a directory holding `SKILL.md` plus optional scripts and reference files) executes in the container of the code execution tool. That is why a request must include the tool to use any Skill. The container is sandboxed: it has no network access, and packages cannot be installed at runtime. Prepare the Skill with those two limits in mind.

**Step 1. Find every outbound call.** Search the scripts and instructions for anything that downloads a file or contacts a service. None of it can work in the container.

**Step 2. Bundle what you would have fetched.** A shipping-rules Skill, for instance, can carry its rate table as a file:

```text
shipping-rules/
  SKILL.md
  RATES.md
  scripts/
    quote.py
```

Bundled files consume no context until Claude accesses them.

**Step 3. Remove install steps.** Delete any instruction that tells Claude to install a package mid-task, and rewrite scripts that depend on one.

**Step 4. Upload through the Skills API.** The `/v1/skills` endpoints are where you create and upload your own Skills.

**Step 5. List it in the request.** Add the uploaded Skill to `container.skills` the same way you would add a pre-built one such as `xlsx`, and include the code execution tool.

**Step 6. Check your platform.** Cloud platforms that offer Skills follow these Claude API details, with exceptions in sharing scope (how custom Skills are shared) and in availability. On Microsoft Foundry, for example, Skills work only on deployments hosted on Anthropic, and the skill version download endpoint (`GET /v1/skills/{skill_id}/versions/{version}/content`) is not supported.